**Taking stock of what a travel add-on can do**

An IT administrator at a small events company keeps a sheet recording what each add-on used by staff is able to do. A colleague has asked to use the Civitatis plugin for Claude, which searches, plans and books tours and activities, so he needs the exact names of its tools.

The plugin's page in the Claude marketplace names seven:

- add-to-cart
- check-availability
- check-availability-batch
- get-activity-detail
- list-activities
- search-activities
- suggest-itinerary

He copies the names as written. Two concern availability, three have activities in their names, one suggests an itinerary and one adds to the cart. None of the seven is named for checkout, which matches how booking works with the Civitatis plugin: the user gets a secure checkout link and completes the booking on civitatis.com.